Tomás builds web apps for a fitness-class startup. His manager wants live Zoom classes captured from inside the browser, and he cannot find an SDK call that hands him the unprocessed audio and video.

He cannot find one because none exists. The Raw Recording guide in the Zoom plugin, a partner-built Claude plugin in Anthropic's knowledge-work-plugins repository, states that Web has no native SDK support for raw recording, which is the capture of unprocessed frames directly from the Zoom SDK. For browser-based recording the guide gives two steps. First, use a third-party browser recording solution. Second, call the recording API so that the "This meeting is being recorded" notification is triggered. The guide marks the second step as important and says it is required for compliance, so adopting an outside recorder does not free Tomás from making that API call.